**Picking the session-level thread out of the list**

A film-location scouting app built on Claude Managed Agents (beta) has a coordinator agent send helpers to research beaches, warehouses and rooftops. Its developer expects three entries in the session's thread list, finds four, and hides the extra one by matching on the agent's name.

That fourth entry is the primary thread. In a multiagent session every agent runs in a thread, an event stream with its own conversation history, and the session-level event stream is itself the primary thread. The thread list includes it alongside the helpers' threads. Its marker is `parent_thread_id`, which is null for the primary thread, so the name match can go. In Python:

```python
for thread in client.beta.sessions.threads.list(session_id):
    if thread.parent_thread_id is None:
        primary = thread
```

The SDK adds the `managed-agents-2026-04-01` beta header to this call automatically.